# Choosing OpenTelemetry options in the Anthropic Go SDK

The Anthropic Go SDK traces Claude API calls through OpenTelemetry, where a tracer provider is the object that creates the tracers recording spans. Each tracing need below maps to one setting.

**The application registers its provider globally.** Call `otel.SetTracerProvider(provider)` ahead of the first request you want traced, and create the client plainly with `anthropic.NewClient()`.

**A client should use a particular provider.** Hand it over at construction with `option.WithTracerProvider(provider)`.

**You want to choose the traces content mode.** The client option is `option.WithOpenTelemetryTracesContentMode(...)`, and `option.OpenTelemetryContentModeContent` is one value it accepts.

**One client should have OpenTelemetry off.** Construct that client with `option.WithoutOpenTelemetry()`.

**A call should carry a conversation ID.** Add `option.WithOpenTelemetryConversationID(...)` as a request option on that call.

The four SDK options look like this in code:

```go
client := anthropic.NewClient(
    option.WithTracerProvider(provider),
    option.WithOpenTelemetryTracesContentMode(option.OpenTelemetryContentModeContent),
)
quietClient := anthropic.NewClient(option.WithoutOpenTelemetry())

message, err := client.Messages.New(ctx, params, option.WithOpenTelemetryConversationID("conv_42"))
```

Notice where each option appears. The provider, the content mode and the off switch are arguments to `anthropic.NewClient`, so they configure a client. The conversation ID `"conv_42"` follows `ctx` and `params` in `client.Messages.New`, so it applies to that single request. Global registration is the one choice made through the `otel` package, imported as `go.opentelemetry.io/otel`.